Keisha coordinates interviews for a software company. An interviewer has fallen ill, so a session needs to move, and the hiring manager wants to know what the earlier interviewers wrote about the applicant.

The official Greenhouse MCP server, which connects Claude to a Greenhouse recruiting workspace, covers interviews and scorecards. Its listing in the Claude marketplace says Claude can schedule and update interviews, see interviewers and interview kits, and read or create scorecards and their answers. Keisha can ask Claude in plain language to update the interview, show who the interviewers are and which interview kit applies, and read back the existing scorecards. The listing's own sample request for this kind of work is "Summarize the scorecards for Priya's final round".